**I passed `CLAUDE_CODE_SESSION_ACCESS_TOKEN` straight to my JWT library. Is that the right input?**

Not yet. In a Claude Code self-hosted environment (public beta, Team and Enterprise plans), the value is a standard three-part JWT with a prefix in front:

```text
sk-ant-cc-<base64url header>.<base64url payload>.<base64url signature>
```

Remove `sk-ant-cc-` first, and hand the remainder to the library. Check for the prefix before stripping it, and reject any value that doesn't begin with `sk-ant-cc-`. Tokens issued to Anthropic-hosted cloud sessions start with `sk-ant-si-` instead and are signed by a different key set. In Python the step looks like this:

```python
PREFIX = "sk-ant-cc-"
if not raw.startswith(PREFIX):
    raise ValueError("not a self-hosted runner session token")
token = raw.removeprefix(PREFIX)
```